**Leaving the field out does not erase delegation settings**

Omitted fields are preserved when an agent is updated in the Claude Managed Agents beta, so wiping the whole delegation block takes an explicit null. Java callers write `.multiagent(Optional.empty())`, Rust callers `.multiagent(Nullable::Null)`, C# callers `Multiagent = null`, Ruby callers `multiagent: nil` and TypeScript callers `multiagent: null`. Go needs `Multiagent: param.NullStruct[anthropic.BetaManagedAgentsMultiagentParamsUnion]()`, and PHP needs `requestOptions: ['extraBodyParams' => ['multiagent' => null]]`. All of them express `"multiagent": null`. The Python version, for an existing `agent` and SDK `client`:

```python
cleared_agent = client.beta.agents.update(
    agent.id,
    multiagent=None,
)
```